When transcript requests for local sessions (sessions on users' machines) fail with 503 Service Unavailable while the sessions themselves still appear in listings, one documented cause matches that pattern in Anthropic's Compliance API. The metadata remains visible, but the transcript content is not served. This happens when the organization's customer-managed encryption key cannot currently be used.